Keeping the internal organization out of Anthropic's application site, the Verification Portal, is the safe course for a company whose customers are served from a different organization. The customer-serving organization submits. A Claude Platform company then waits for approval and links the internal organization, knowing that an earlier portal visit from it can block that link. A company on Claude Models on Google Cloud (Anthropic managed) or Claude Platform on AWS asks its account team about internal use. These steps apply to Enterprise Frontier Safeguards (EFS), which is in beta.